Adaptive thinking and extended thinking are two thinking modes found across Claude models. Under adaptive thinking, the model itself decides how much to think, and the effort parameter steers that decision. Extended thinking is the manual alternative, built around `budget_tokens` and found on earlier models. Claude Haiku 4.5 is an example of a model with extended thinking, while Claude Haiku 5.5 is an example of one with adaptive thinking.